**Memo to IAM administrators: approving access to Claude Platform on AWS**

Requests for access to Claude Platform on AWS, the Anthropic-operated Claude API that uses AWS for access control, fall into two kinds. The kind depends on how the caller authenticates.

One method is AWS IAM with Signature Version 4 (SigV4), in which each request is signed with AWS credentials. It is the primary, enterprise-native path and works with the IAM policies, roles and auditing already in place. The other method is an API key, meant for simpler paths such as scripts and local development. The base URL and request format are identical for both.

| IAM action | SigV4 caller | API key caller |
| --- | --- | --- |
| `aws-external-anthropic:CreateInference` on the workspace | Required | Required |
| `sts:GetWebIdentityToken` | Required | Required |
| `sts:TagGetWebIdentityToken` | Required | Required |
| `aws-external-anthropic:CallWithBearerToken` | Not needed | Required |

An API key does not reduce the permission set. Its principal needs everything that a SigV4 principal needs, both STS actions included, and `CallWithBearerToken` on top. Grant that last action to the principals that should be allowed to use keys.

When a ticket quotes a 403 `permission_error` that names either STS action, read the principal from the error message and give it both STS actions, even though only one may be named.

Developers sometimes ask where their key comes from. Send them to the AWS Console, under **Claude Platform on AWS → API keys**, where they click **Generate a key** and copy the value. The Claude Console does not manage these keys. A key created for first-party API access in the standard Claude Console at platform.claude.com does not work with the Claude Platform on AWS endpoint.